**Q: I thought there was just one way to call Claude on Google Cloud, but I keep seeing two different hostnames. Are the requests interchangeable?**

They differ in both endpoint and request shape. Anthropic gives two Google Cloud examples of the Claude Messages API. Google managed calls `aiplatform.googleapis.com` with `:rawPredict`, puts the model in the URL and sends `"anthropic_version": "2026-10-21"` in the body:

```
https://aiplatform.googleapis.com/v1/projects/$ANTHROPIC_VERTEX_PROJECT_ID/locations/global/publishers/anthropic/models/claude-opus-5-5:rawPredict
```

Anthropic managed calls `claude.googleapis.com` with a path ending in `/invoke/v1/messages`, sends the header `anthropic-version: 2026-10-21` and puts `"model": "claude-opus-5-5"` in the body:

```
https://claude.googleapis.com/v1/projects/$ANTHROPIC_GOOGLE_CLOUD_PROJECT/locations/global/workspaces/$ANTHROPIC_GOOGLE_CLOUD_WORKSPACE_ID/invoke/v1/messages
```

Both examples authenticate with a bearer token from `gcloud auth application-default print-access-token`.